**Q: I've run mail-merge campaigns for years. How does outreach-composer personalize a batch, and what happens when there's nothing to say about a prospect?**

The outreach-composer skill in Anthropic's Small Business plugin rejects merge-field templates like this one:

```
Hi {{first_name}}, I noticed {{company}} is doing great work in the
{{industry}} space.
```

Its gotchas file says recipients recognize a template instantly, and that a message that could go to any company with two words changed is not personalized. Calling it personalized, the file adds, is worse than sending it plain.

Instead, each message opens with that company's own trigger, meaning the specific reason for contacting it. Twelve prospects therefore get twelve different first lines. When a prospect has no trigger, the message is shorter and "honestly cold."